**Our team sends Claude requests from dozens of call sites. I'd like one piece of code that sees each outgoing request and each response, without editing every call. Does the Anthropic SDK offer that?**

It does, through middleware, which is also called an interceptor. Middleware is a hook in the Anthropic SDK that runs your code at two points: before the HTTP client sends a request, and after the HTTP client receives the response. Your code isn't limited to watching. Each middleware can inspect the outgoing request or replace it, and it can inspect the returning response or replace that too. You register middleware when you create the client, so the individual call sites stay as they are.